**Reading notes: four caveats before quoting Anthropic's subagent coding result**

The headline says that Claude Opus 5.5 at `medium` effort, delegating to Claude Haiku 5.5 subagents, cost 30% less and passed 3.3 percentage points fewer attempts than Claude Opus 5.5 alone at `medium`. With a delegation system prompt, the figures were 32% less and 4.2 points fewer.

**Caveat 1: the setup was specific.** The runs of October 21 to 23, 2026 covered 134 repository coding tasks scored by hidden tests, five attempts each in three runs. They used the `multiagent_20261001` orchestration type on Claude Managed Agents, with a single predefined subagent, no inline agents and no dynamic workflows.

**Caveat 2: the cost figure has exclusions.** It is token cost at list prices with 5-minute prompt caching, without session runtime. It also omits the evaluation's extra check on tool calls. Including that check reduces the prompted saving to 27% (25% to 30%).

**Caveat 3: the scoring rules inflated the loss.** The evaluation voided an attempt when it could not confirm that its safety checks saw every step, and it scored voided attempts as failures. Only subagent configurations had them: 72 of 2,010 with the prompt, 57 in a single run. Leaving out safety-stopped and voided attempts on both sides narrows the prompted gap to 1.7 points (4.4 fewer to 1.1 more). The rules explain part of the loss, not all of it.

**Caveat 4: a simpler alternative did about as well.** Routing some tasks to Claude Opus 5.5 at `low` and the rest to `medium` yields a calculated straight line of pass rate against cost. At their own cost, the subagent configurations sat 0.5 points above it with the prompt and 1.1 above without. Both intervals span zero, so neither is above or below the line.